"Experimental findings repo section" is a Proposed item on the agenda of the MCP Progressive Disclosure Working Group, the Model Context Protocol group exploring how primitives might be organized beyond flat lists. It calls for a dedicated part of the repository where implementations and evaluation results would be kept. The item's champion is listed as TBD, so no one leads it yet.